# An annotated Claude Tag workspace resource

The block below manages a Slack workspace's Claude Tag settings with the Anthropic Terraform provider. Claude Tag's API is in beta and open to Claude Enterprise organizations only.

```hcl
resource "anthropic_beta_claude_tag_slack_workspace" "main" {
  id = var.claude_tag_workspace_id

  settings = {
    enabled = false
  }
}
```

**`id`** expects the Claude Tag ID that starts with `slws_`, not Slack's own workspace ID. When only Slack's ID is known, the `find_one_by` argument of the single-workspace data source finds the `slws_` value. The channel resource, `anthropic_beta_claude_tag_slack_channel`, works the other way and takes Slack's workspace and channel IDs in `slack`.

**`settings`** is required, and what it omits matters as much as what it contains. This block names one of the five settings that Terraform clears on omission, so applying it clears the other four: `instructions`, `model`, `environment_id` and `guest_policy`. The workspace then inherits them, and the previous stored values are unrecoverable. Writing `settings = {}` would clear all five.

**`enabled = false`** is written out on purpose. Claude is on whenever no settings level sets `enabled`. Had the line been removed from a workspace storing `false`, Claude would turn on unless the inherited value were also `false`. The reverse case exists too: clearing a stored `true` switches Claude off if `false` is inherited.

**The missing `guest_policy`** deserves a second look. If the workspace currently stores `restrict`, this configuration removes it, and Claude may then answer while a Slack guest is in a channel. Before adding the setting, look up its Terraform form in the Terraform Registry, because settings that are objects in the API are written differently in Terraform.